A learner looking for material on evals (evaluations) in production, rather than ahead of a launch, has one lesson to open in the Claude Academy course "Introduction to evals". Its title is "Evals in production: CI, batch, and drift". No other lesson shares its part of the course, which is called "After launch" and sits between "Before launch" and "Quiz and next steps".